An on-call engineer has a Claude Code helper that reads very long log files. She wants that one helper to compact its context sooner, and she wants her other helpers and the main session left as they are.

The `autoCompactWindow` frontmatter field fits this need. It makes one subagent compact earlier than it otherwise would, and it requires Claude Code v2.1.296 or later. She sets it in the subagent's frontmatter to a token count of `100000` or more, written as a plain integer:

```yaml
---
name: log-reader
description: Reads long log files and reports the errors it finds
autoCompactWindow: 200000
---
```

Here the `log-reader` subagent gets a window of 200,000 tokens. For the setting to change anything, the value has to be below the auto-compact window that the subagent would otherwise inherit. The field has no effect when the whole session runs as this subagent with `--agent` or the `agent` setting.